An Activity object is one entry in the `data` array that the Claude Compliance API Activity Feed returns. Each one carries six top-level fields: `id`, a unique string; `created_at`, an RFC 3339 string giving when the activity occurred; `organization_id`; `organization_uuid`; `actor`, meaning who or what performed it; and `type`, such as `claude_chat_created`. Additional fields depend on the type. Chat events include `claude_chat_id`, for example, and file events include `claude_file_id`.